A pipeline at a travel agency tries to publish an itinerary helper and is told that the name is already in use. The developer is tempted to write a shortcut that always uploads the files onto whatever holds the name.

That shortcut is risky. In the Plugins API (Claude Enterprise organizations only), a `409` `plugin_name_taken` from `POST /v1/organizations/plugins` says only that the name is taken in that marketplace, and someone else might have made the existing plugin.

The safer order has three steps:

1. If one of her own earlier attempts might have created the plugin, she first finds out whether that upload was stored.
2. If `details.plugin_id` in the error is the plugin she intended to update, she uploads a version to it with `POST /v1/organizations/plugins/{plugin_id}/versions`.
3. If it is a different plugin, or `details.plugin_id` is missing, she changes the manifest `name` and uploads under the new name.